At the end of payroll planning, the owner receives a single summary. It opens with the cash verdict, moves to the overdue-invoice reminders that went out and their recipients, and then gives the projected position should those reminders convert. The staged run comes last, with its headcount, total hours, total gross, cash leaving the account, pay date and unresolved flags. This ordered recap is Step 4 of plan-payroll, a skill in Anthropic's Small Business plugin.